A Claude Code hook, a script or prompt triggered by an event, cannot count on another hook having run first, and it cannot see what another hook produced. Listing `check1.sh` before `check2.sh` for the same event does not fix their order, since ordering is non-deterministic. Each hook therefore has to work independently and must not rely on execution order. The cause, as the plugin-dev hook-development skill explains, is parallel execution: every hook that matches an event runs in parallel.